**What may go in my message while Claude's code is waiting?**

*Claude's script called my database tool and is now waiting. I'd like to send the rows, a scanned invoice image and a short hint.*

Send only the rows. With programmatic tool calling on the Claude API (code execution tool `code_execution_20260120` or later), a reply to pending programmatic calls must be a `user` message containing nothing but `tool_result` blocks:

```json
{
  "role": "user",
  "content": [
    {
      "type": "tool_result",
      "tool_use_id": "toolu_01",
      "content": "[{\"customer_id\": \"C1\", \"revenue\": 45000}]"
    }
  ]
}
```

Your hint would be a `{"type": "text", ...}` block in the message, which isn't allowed, even placed after the results. The invoice fails a second rule: each result's `content` has to be a string or `text` blocks. Image, document and other content block types are rejected.